**Q: I'm writing input schemas for the mouse actions in `computer_toolset_20260801`. For which ones is a position required, optional or absent?**

Claude's computer use mouse members handle position in these ways:

- **Optional:** `left_click`, `right_click`, `middle_click`, `double_click`, `triple_click` and `scroll` may include `coordinate: [x, y]`. When it's missing, act wherever the cursor currently is.
- **Absent:** `left_mouse_down` and `left_mouse_up` have the input `{}`. They always press or release at the cursor.
- **Needed:** `mouse_move` takes `coordinate: [x, y]` and moves the cursor without clicking, which also serves for hovering. `left_click_drag` takes both `start_coordinate` and `coordinate`.

Because the press and release members carry no position, `mouse_move` has to place the cursor before them.